**The `iss` parameter in MCP authorization responses**

`iss` is the issuer parameter defined in RFC 9207 Section 2 (OAuth 2.0 Authorization Server Issuer Identification). In version 2026-07-28 of the Model Context Protocol (MCP) authorization specification, authorization servers SHOULD include it in their authorization responses, and that recommendation covers error responses too. Sending it brings a firm obligation: any authorization server that includes `iss` MUST advertise the fact in its metadata by setting `authorization_response_iss_parameter_supported` to `true`, following RFC 9207 Section 2.3.